**Questions before a release: the Zoom plugin's Meeting SDK Windows runbook**

The answers below reflect the Meeting SDK Windows 5-Minute Preflight Runbook, which belongs to the partner-built Zoom plugin for Claude in Anthropic's knowledge-work-plugins repository.

**Is the runbook a mandatory part of the skill?**
It is not. The entrypoint of the skill is `SKILL.md`, and the runbook calls itself "an operational convention (recommended), not a required skill file."

**Can the SDK and API names in an existing integration be trusted at release time?**
They should be checked. Names can drift by version, so the runbook asks for current names to be validated against the docs or raw docs before release. It lists these checkpoints:

```
https://developers.zoom.us/docs/meeting-sdk/windows/
https://marketplacefront.zoom.us/sdk/meeting/windows/annotated.html
raw-docs/developers.zoom.us/docs/meeting-sdk/windows/
raw-docs/marketplacefront.zoom.us/sdk/meeting-sdk/windows/
```

**Does Zoom's version schedule matter for an update?**
Yes. The runbook says to re-check the quarterly version enforcement windows ahead of release updates.

**What should the app do when it shuts down?**
It should leave the meeting and release SDK resources cleanly, and it should remove its listeners and subscriptions as part of component or app teardown.

**A pre-release test returns a 401 or a signature error. Where does the team look?**
According to the runbook's fast decision tree, this symptom points to the backend's signature claims, to time skew, or to app credentials that do not match. The signature in question is the Meeting SDK signature/JWT, which the backend generates.